**Rotated a token in a vault after the backup: which one will the restored server use?**

*I figured I could start our restored self-hosted Claude Managed Agents server and fix credentials later at my leisure.*

The restored database contains the secrets as they stood when the backup was taken, so your earlier token is in there, and the server is able to use it from the moment it starts. That makes this a step for before startup.

List every vault credential that you've replaced or removed since the backup. For each one, go to the service that issued the earlier credential and revoke it there. For example, if you swapped an old token for a new one after the backup, revoke the old token at its issuing service.